**Claude Opus 5 for spreadsheets and slide decks**

Claude Opus 5 handles office and document tasks. It generates complex, multisheet spreadsheets with non-trivial formulas, and it works with such spreadsheets too. It also produces well-structured slide decks. When the output has to follow a specific style or template, include that style or template in the prompt sent to Claude Opus 5.